**Reading a single Bundle attachment in Claude Tag**

To look up one specific attachment between a Claude Tag Bundle and a Slack channel or workspace, send a GET request to `/v1/organizations/claude_tag/bundles/{bundle_id}/targets/{target_id}` on the Claude API. Such an attachment is called a Bundle Target, and the response describes only the one whose identifier appears in the path. The operation is named Get Bundle Target, and it is in beta.